The string `output-300k-2026-03-24` is a beta name, and the Claude Java SDK accepts it as the argument to `.addBeta(...)` when a Message Batch (asynchronously processed Messages API requests) is created. With it, batch requests may set `max_tokens` up to 300,000. It works only on supported models, a group that leaves out Claude Opus 5.6 and Claude Sonnet 5.6. In this example `supportedModel` names a model that supports the beta.

```java
import com.anthropic.models.beta.messages.batches.BatchCreateParams;

client.beta().messages().batches().create(BatchCreateParams.builder()
    .addBeta("output-300k-2026-03-24")
    .addRequest(BatchCreateParams.Request.builder()
        .customId("request-1")
        .params(BatchCreateParams.Request.Params.builder()
            .model(supportedModel)
            .maxTokens(300000L)
            .addUserMessage("Write a full reference manual")
            .build())
        .build())
    .build());
```